**Q: Can I just watch the videos in "AI Fluency for small businesses," or do I have to set something up?**

You need access to a language model. This Claude Academy course has you practice what you learn by working directly with a language model throughout the program, so watching alone won't cover the activities. The first lesson includes an exercise for getting access, and it takes 5–10 minutes. One free route is to create a Claude account at claude.ai; Claude is Anthropic's AI assistant and the one featured in the course examples. You can also use another AI chatbot if you prefer.